For `claude-opus-5-5` (Claude Opus 5.5), per-message effort is in beta on all listed platforms, which holds for no other model. The feature changes effort mid-conversation with a `system` message in the Messages API. Coverage includes the Claude API, Claude Models on Google Cloud (Anthropic managed and Google managed), Microsoft Foundry (hosted on Anthropic and hosted on Azure), Amazon Bedrock, Amazon Bedrock (`bedrock-runtime`) and Claude Platform on AWS. On `bedrock-runtime`, the beta value goes in the request body's `anthropic_beta` array.